**Hosted on Azure and Hosted on Anthropic**

Hosted on Azure and Hosted on Anthropic are the two hosting options for Claude deployments on Microsoft Foundry, and the option decides which features work. A Hosted on Azure deployment returns a 400 for four features: code execution, Agent Skills (Messages API), programmatic tool calling and the Files API. All four require a Hosted on Anthropic deployment. Hosted on Azure also restricts the web tools to their basic versions, `web_search_20250305` for web search and `web_fetch_20250910` for web fetch.